Kwame manages infrastructure for a logistics startup. Reviews and security checks happen only when someone thinks to request them, and he wants them to run by themselves on each developer's machine.

Claude Code hooks are built for this. They are user-defined shell commands, HTTP endpoints, or LLM prompts that execute automatically at specific points in Claude Code's lifecycle. They trigger on specific actions and can run subagent tasks, meaning work handed to an isolated Claude instance, without manual invocation. Anthropic's subagents guide recommends hooks when every commit should be reviewed automatically before it's created, when security checks should run without anyone remembering to ask, and when CI-like quality gates belong in the local development process. Kwame's goals match that list.